**Q: So here's my situation: I have an application with a great many tables, and I want them copied into our data warehouse, old records included, and then kept current. What does the Celigo plugin for Claude offer for that?**

Look at `building-syncs`, one of the skills in the Celigo plugin listed in the Claude marketplace. It is for building Celigo syncs, also called Celigo Data Ingestion. A sync is a managed pipeline that replicates many tables from a source application into a data warehouse. Its features include a historical backfill, which matches your need for the old records, and incremental runs, which match your need to keep the warehouse current.